Keeping a tool's definition out of the initial system prompt, and bringing it in only when it is needed, is done in the Claude API with `defer_loading: true`. The trigger for loading is tool search: the definition comes in when a search returns a `tool_reference` pointing to that tool. The wait tool (`wait_20261101`) is the only tool that can't be deferred. For `computer_toolset_20260801` and `browser_toolset_20260801`, deferral is declared member by member in the toolset's `configs` object, with every enabled member given an identical value, because the API rejects `defer_loading` placed on the toolset entry.